# Worked example: following a plugin bundle through the Claude directory developer portal

Priya is submitting a plugin bundle to the Claude directory, and she reads its status in the developer portal at each visit.

**First visit: Draft.** Nothing has reached Anthropic yet, so the move is hers. She selects **Continue submission** and submits.

**Second visit: Scanning.** The security scan is either queued or running, and Priya has nothing to do. Should a scan attempt fail on Anthropic's side or on GitHub's, the directory retries it.

**Third visit: Needs changes.** This status has two possible causes: the newest version didn't pass, or the scanner couldn't fetch or accept the plugin. Priya reads the plugin's page, which names what to change, then pushes a fix and resubmits.

**Fourth visit: In review.** An Anthropic reviewer is now checking the listing. Her version was held, so the status card names the category it's held for. She waits for the reviewer's decision to appear on the plugin's page.

**Fifth visit: Approved.** The version passed, but it isn't live, so Priya holds off on telling users to install it. A plugin is installable only once its status is **Published**. The card says who publishes it: an Anthropic reviewer, the developer, or the directory by itself. Hers names the developer, so publishing is up to her.

Priya never saw **Withdrawn**, which is another plugin status. It means nothing is under review or listed, and nobody needs to act.